**Am I right that in the current Claude Managed Agents self-hosted sandbox examples, the environment key never sits inside a Modal sandbox?**

That's correct, and it applies to Daytona and Vercel as well. In the anthropics/claude-quickstarts self-hosted sandboxes examples, the sandbox no longer holds the environment key (the key minted in the Console for the self-hosted environment) on Daytona, Modal or Vercel. Each sandbox gets a per-session secret instead, and a work item that arrives without one is refused.

This changed when the examples moved from anthropics/claude-cookbooks. It does not extend to `cloudflare-containers/`, which still has to pass the key into its container. Per-session secrets arrived in version 0.124 of the `anthropic` and `@anthropic-ai/sdk` SDKs.